Between implementation and verification, the Harness Loop plugin by Thinh Le has a step that examines the change set on four points: whether it is correct, whether it is faithful to the contracts, whether it contains duplication and whether it drifts from conventions. Findings are reported and triaged. That fourth stage of the loop is the skill `harness-review`.